Each hackathon season, a coding bootcamp's chat bot adds new teaching assistants to its Claude Console organization. The bot authenticates with an API key. Ahead of the February 2027 cohort, Temi is rebuilding it and has to choose which credential the invitation step should use.

An access token is the right choice. Inviting members counts as a sensitive action, and on January 7, 2027, API keys lost the ability to perform sensitive actions in a Claude Console organization by default. Access tokens are the credential to use in their place.

The old bot may still succeed, because Anthropic turned on a setting that lets API keys perform sensitive actions for most organizations whose keys had recently done so. That setting also lets API keys manage admins, so Temi should ask an admin to check it as well as moving the bot to an access token.